# How to issue and place an Agent Proxy key

The self-hosted Agent Proxy (public beta) for Claude Code reads its key from a file on its Linux VM. Issuing the key takes permission to manage your whole organization, and a first key requires all the environment's runners to be on Claude Code v2.1.352 or later. Type these commands yourself, in your own terminal on the VM. Check first that `sudo -l` lists `use_pty`, and add `Defaults use_pty` with `visudo` if it doesn't.

**1. Make the empty file.** Leave this out when replacing a key, since it empties an existing file.

```bash
sudo install -m 600 -o agent-proxy -g agent-proxy /dev/null /etc/agent-proxy/agent-proxy-key
```

**2. Save the script** as `/usr/local/sbin/save-agent-proxy-key`, owned by root, mode 755.

```bash
#!/bin/bash
set -eu
KEY_FILE=/etc/agent-proxy/agent-proxy-key
[ -t 0 ] || { echo 'Run this in a terminal' >&2; exit 1; }
[ -f "$KEY_FILE" ] && [ -w "$KEY_FILE" ] || { echo "Can't write $KEY_FILE" >&2; exit 1; }
read -rs -p 'Agent proxy key: ' KEY
echo
[ -n "$KEY" ] || { echo 'No key entered' >&2; exit 1; }
printf '%s' "$KEY" > "$KEY_FILE"
echo Saved
```

**3. Start it** and wait for `Agent proxy key:`.

```bash
sudo -u agent-proxy bash /usr/local/sbin/save-agent-proxy-key
```

If `sudo -l` shows `log_input`, `log_ttyin` or `LOG_INPUT`, `sudo` can record the key. Sign in as root without `sudo` and swap `sudo -u agent-proxy` for `runuser --pty -u agent-proxy --`.

**4. Issue the key.** On claude.ai, go to **Organization settings > Cloud environments**, open the self-hosted environment, and on the **Configuration** tab, under **Agent proxy keys**, click **Issue agent proxy key**. Choose a label and a lifetime, and plan to replace the key before it expires.

**5. Enter it at once.** The key is shown a single time. Skip the dialog's next steps, look for `Saved`, and don't print the file.

Keep the key off command lines, chat, `tee`, cloud run-command services, and `sudo` or SSH password prompts. Leave `set -x` and other tracing off.